**Q: My Claude Agent SDK callback keeps getting the reason "Your organization requires approval for this tool". I'm in `bypassPermissions` mode, so where is this coming from?**

The tool is a claude.ai connector tool that your organization has set to `ask`. Every call to such a tool goes to your `canUseTool` callback, the function that handles calls needing approval, with the reason `Your organization requires approval for this tool`. Neither `bypassPermissions` mode nor a matching allow rule changes that, because the call leaves permission evaluation at the ask rules step, ahead of both.

Switching to `dontAsk` mode won't get the call approved either. That mode never prompts, so Claude Code denies the call instead.